Claude Platform on AWS controls API access through AWS IAM, using actions under the `aws-external-anthropic` prefix. Five of the environment actions each authorize exactly one route:

| Action | Route |
| --- | --- |
| `CreateEnvironment` | `POST /v1/environments` |
| `ListEnvironments` | `GET /v1/environments` |
| `UpdateEnvironment` | `POST /v1/environments/{id}` |
| `ArchiveEnvironment` | `POST /v1/environments/{id}/archive` |
| `DeleteEnvironment` | `DELETE /v1/environments/{id}` |

Archiving and deleting an environment are separate routes, and each has its own action.